Measuring how large a prompt really was on the Claude API takes three numbers once prompt caching is active: the tokens processed uncached, the tokens written to cache and the tokens read from cache. Watching only the first understates the size, and an agent hours into a run can show just 4K there because the cache served the remainder. The formula over the response's `usage` fields is:

```
input_tokens + cache_creation_input_tokens + cache_read_input_tokens
```

The lone `input_tokens` field is only the uncached part.